**Q: A command hook in a Cowork plugin can only approve or block, correct?**

Not quite: there is a third option. The component schemas in Anthropic's create-cowork-plugin skill list three decisions for command hooks, which are the hooks that run a command for deterministic checks rather than evaluating a prompt. The decisions are `approve`, `block` and `ask_user`, and `ask_user` asks for confirmation. The hook reports its verdict by returning JSON to stdout, with a `decision` field and a `reason` field. The skill's example blocks a file write and states why:

```json
{
  "decision": "block",
  "reason": "File write violates naming convention"
}
```